**`active_message_count` is null on some rows and 0 on others. Same thing?**

They mean different things. On the Claude API's List User Activity endpoint (`GET /v1/organizations/analytics/users`, available to Claude Enterprise organizations with a `read:analytics` key), `claude_tag_metrics.active_message_count` reports Slack messages that made a user active in Claude Tag, and its special values follow an order.

First, if Claude Tag data cannot be read for the request, the value is null. When the data is readable, a row filtered by project (a `project_id` filter in `filter[]`) shows 0. Any other row shows null if none of the days it covers was measured.

A null therefore signals unavailable or unmeasured data, so converting it to zero in a dashboard would report inactivity that was never measured.